"Link your Claude account" and "Link your Claude identity" are labels for the Claude sign-in button, which an application uses for signing in with Claude. "Link your Claude organization" sounds close but serves a different control: it is the phrase for the Linked billing button, whose link starts the Linked billing approval. Both buttons come with Claude Platform OAuth, a beta service that can change and might not be suitable for production use.